On 2026-12-16, two routes that gave each model its own fixed prompt or tool set were rejected by the Claude API. The upgrade from Claude Sonnet 5.5 to Claude Opus 5.5 failed with a 400 on the switching request, while the round trip Opus 5.5, Sonnet 5.5, Opus 5.5 failed with a 400 when it came back. Each time, the rejection was on a thinking block from Sonnet 5.5. These requests used the `"error"` setting of `prefix_mismatch_behavior`; its `"drop_block"` setting drops just the other model's blocks.